**Q: I'm fairly new to TypeScript, and I'd like to tweak how Claude Code handles a few things. Do I need to write a mod by hand and then restart everything to try it?**

Neither step is required. Mods are small TypeScript functions that run before, after, or instead of something Claude Code does, and you can ask Claude Code to write one for you. Anthropic says Claude Code can then install the mod and hot reload it in your session, meaning the new code is loaded into the session that is already running. Bear in mind that Claude Code mods aren't sandboxed, and Anthropic advises installing them only from sources you trust.